A medical writer named Tomás has taken over a colleague's half-finished protocol project and wants to know what must be in the folder before the title page and first sections can be drafted.

He is working with the clinical-trial-protocol skill for Claude Code, from Anthropic's `anthropics/healthcare` repository. Its Step 2 subskill, Clinical Protocol Foundation, writes the title page and Sections 1-6, and it lists three required inputs:

- `waypoints/intervention_metadata.json`
- `waypoints/01_clinical_research_summary.json`
- at least one protocol template, a `.md` file, in the `assets/` directory

The two JSON files are waypoints, files saved by earlier steps of the workflow. The first describes the intervention and the second holds the Step 1 research. Tomás checks that both exist and that `assets/` contains a Markdown template before continuing.